# Troubleshooting: data or people missing from Claude Code usage analytics

## Symptom 1: one team member does not appear in the reports

Claude Code usage analytics track how an organization uses Claude Code, including a per-user list of accepted lines of code. When a specific person is absent from that reporting, look at the Claude Code version they run. Support for usage analytics begins with Claude Code **version 2.0.28**; no earlier release supports the feature.

**Fix:** ask the missing user to move to the most recent version of Claude Code. If a manual update is needed, they run:

```bash
claude update
```

Data on the **Usage** tab refreshes daily, so keep that schedule in mind when you check the list again.

## Symptom 2: you cannot reach usage analytics at all

Check your plan first. Individual Pro, Max, and Ultra plans do not have Claude Code usage analytics at this time, so a subscriber on one of those paid individual plans has no way to open the feature.

If you belong to an organization, check your role next. Access goes to these groups:

- On Team plans, Owners and Primary Owners.
- On Enterprise plans, Owners, Primary Owners, and Admins. This requires a Chat + Claude Code seat on usage-based plans or a Premium seat on seat-based plans.
- In the API Console, the Admin, Billing, and Developer roles.

Team and Enterprise users find the data under **Analytics > Claude Code** at claude.ai/analytics/claude-code. Console users go to the **Claude Code** page at platform.claude.com/claude-code.